Periodic refetching, regardless of timestamps, is the way to keep a stored transcript current when new messages can arrive without moving the session's `updated_at` field. Among the sessions that Claude Enterprise organizations retrieve from the Compliance API remote session endpoints, this warning applies to Claude Duet. Such sessions are available in beta and can be recognized by a `product_surface` of `claude_duet`.